**My script exits when it sees `requires_action` from a Managed Agents session, since I figured the run was over. The work is half done, though. What's going on?**

`requires_action` means the agent is not finished. In Claude Managed Agents (beta header `managed-agents-2026-04-01`), it tells you the session is waiting on your client, and there are two things it can be waiting for:

1. A decision on a paused tool call, which you give with a `user.tool_confirmation` event whose `result` is `allow` or `deny`.
2. The output of a custom tool, meaning a tool your own code runs, which you return with a `user.custom_tool_result` event.

Both are POSTed to `/v1/sessions/$SESSION_ID/events`. Change the script so that `requires_action` triggers the matching reply, then keep reading events.